After pulling a colleague's branch, Yusuf finds that his weather dashboard no longer builds. He has fallen into a tiring cycle: run the build, read the error, install whatever is missing, run the tests, and read the next error.

Claude Code can take over that cycle because it runs terminal commands. It can execute Yusuf's build script, run his tests, and install packages. It also uses the output of each command to decide what to do next. Yusuf might ask, "Run the build, fix what fails, and then run the tests." If the build output points to a missing package, Claude Code can install it and build again. Yusuf keeps control through Claude Code's permission modes, and he can have it ask him before it runs commands.